Before letting several agents loose on his game studio's backend, Kwame wants to know what each will be told to look for.

In Phase 2 (Codebase Exploration) of the `/feature-dev` workflow, the Feature Development Plugin launches 2-3 `code-explorer` agents, its specialists for examining existing code. The plugin's README, in Anthropic's `claude-plugins-official` repository, shows the kinds of task they receive:

- "Find features similar to [feature] and trace implementation"
- "Map the architecture and abstractions for [area]"
- "Analyze current implementation of [related feature]"

The bracketed words are placeholders. If Kwame is adding a friends leaderboard, one agent could look for comparable features and trace how they are implemented, a second could map the architecture and abstractions of the relevant area, and a third could analyze a related feature as it works now. Each agent covers a different aspect.